**Q: Our plan is a cheap model doing the work and asking a stronger model for advice. That has to cost less than just running the strong model, right?**

Not when the advice is requested on most tasks. Anthropic tested this on Chartography, a chart-reading benchmark, using Claude Managed Agents. The executor (the model doing the work) was Claude Opus 5 at low effort, and the advisor (the model it consults) was Claude Fable 5.1. The executor consulted on 88% of tasks, and the pairing averaged 65.0 at $0.47 USD a chart. Claude Fable 5.1 working alone at `medium` effort scored 67.5, a match within run-to-run noise, while the pairing cost about 1.8 times as much per task. Check your consult rate before counting on savings.